A Message Batch object with nine fields comes back when a batch is created through Claude's Message Batches API. In Anthropic's example, `ended_at`, `cancel_initiated_at` and `results_url` are still `null`, the `processing_status` is `"in_progress"`, and `expires_at` falls 24 hours after `created_at`.

```json
{
  "id": "msgbatch_01HkcTjaV5uDC8jWR4ZsDV8d",
  "type": "message_batch",
  "processing_status": "in_progress",
  "request_counts": {
    "processing": 2,
    "succeeded": 0,
    "errored": 0,
    "canceled": 0,
    "expired": 0
  },
  "ended_at": null,
  "created_at": "2024-09-24T18:37:24.100435Z",
  "expires_at": "2024-09-25T18:37:24.100435Z",
  "cancel_initiated_at": null,
  "results_url": null
}
```